**Deciding who handles an interaction**

To place a new interaction, a developer building an interactive interface for a Claude conversation can ask what the interaction needs. Does it depend on understanding language, or does it cause Claude to respond? Then its home is the chat input, as with a follow-up question. Is it a direct action on something the interface already controls, like collapsing a content section? Then the interface takes care of it. This test is the boundary that Claude's design guidelines draw between chat and an MCP App.